# Troubleshooting: Compliance API data or access is not what you expected

**"My Admin API key reads the Activity Feed, but I need chats."** In the Compliance API, a credential's type and scopes decide its reach. The Activity Feed takes any key with `read:compliance_activities`, and the Safety Case endpoints accept some Compliance Access Keys and Console Admin API keys. Other endpoints, chats among them, need a Compliance Access Key that has the relevant scope.

**"I want to read a flagged message with my key."** That operation is the exception to key-based access. It authenticates with an access token.

**"Our organization has no key to send."** Claude Platform on AWS organizations and Claude Models on Google Cloud (Anthropic managed) organizations don't create Compliance Access Keys or Admin API keys. They read the Activity Feed and call the Safety Cases API with the platform's own credentials and base URL. On Google Cloud, leave the workspace out of the base URL.

**"Which sessions on users' machines have transcripts?"** The local session endpoints return what was captured while users were signed in with their Claude Enterprise account. The products covered are Claude Code, Cowork, Claude Science, Claude in Chrome, Claude for Microsoft 365, and the Claude add-ins for Google Docs, Google Sheets, and Google Slides.

**"The local endpoints aren't where my session is listed."** Check whether the session is remote. Claude Tag sessions begun in Slack, Cowork sessions begun on claude.ai web or mobile, and new projects experience sessions (wherever they run) belong to the remote session endpoints. Remote sessions execute in Anthropic-managed cloud environments, with a self-hosted runner pool as a further option for Claude Tag.